**The hand-entered feature list in rfq-to-quote**

The hand-entered feature list is what the Claude for Manufacturing `rfq-to-quote` skill has Claude offer when Fusion is not connected and no estimating model can be built. Claude prefills it as intake read the inputs: from the drawing on path C2 (drawing) or path B (drawing plus a different prior part's model), or from the text on path A (text only). Each feature carries its view, zone and reading basis. The estimate is emitted with these values:

```
origin: hand_entered
cad_backend: none
document_integrity: not_applicable
```

The list goes to Gate 3 exactly like a model, and the feature path derives hours from it once it is confirmed.